**Q: I'm a new admin on our Claude Enterprise plan, which has Standard and Premium seats. How do I bump a teammate up to the bigger seat, or back down?**

On a legacy seat-based Enterprise plan, Admins and above can move members between the two types within the seats the organization already has:

1. Open **Organization settings > Members**.
2. Locate the teammate.
3. Click the dropdown under **Tier**.
4. Choose "Standard" or "Premium."

The change affects usage limits. A member who goes from Standard to Premium gets higher limits, and one who goes from Premium to Standard gets lower limits. If every Premium seat is already taken, selecting Premium prompts you to purchase another seat.